**An `elst_...` ID that matches no readable eligibility list version**

If the ID in a download request does not belong to any eligibility list version the organization is able to read, the Claude API answers with HTTP 404. This happens on the beta Download Eligibility List endpoint, `GET /v1/user_profiles/eligibility_lists/{eligibility_list_id}/content`, which only approved platforms can call. A retired file also produces a 404, so the response body distinguishes the cases: for an unmatched ID, `error.details.error_code` holds `eligibility_list_not_found`.